**Timeline: one session with a `read_only` memory store**

This trace follows a Claude Managed Agents (beta) session in a self-hosted sandbox. The agent has the `bash` tool and a glossary store attached with `read_only` access. The worker is your process that serves the session.

**Start.** The store and its version history live with Anthropic. The worker places a working copy under `/mnt/memory/` in your sandbox.

**An `edit` call targets a glossary file.** The worker's `edit` tool refuses, as its `write` tool would, because the path is under the store's directory.

**A `bash` command rewrites the file.** This succeeds. Read-only access prevents upload and does not lock the local files. A custom tool or MCP server served from the sandbox could do the same, since each runs with the worker's permissions.

**Later reads.** Tool calls now see the rewritten text. The worker does not restore the original by itself, so this continues while it serves the session.

**The hosted store.** The local rewrite never reaches it. The worker uploads nothing from that directory, and the memory store endpoints reject write requests that use the session's per-session credential, `secret` (`Secret` in C# and Go).

**A new version appears.** If the file is updated in the store while the session is being served, the next sync overwrites the local file with that version.

**End.** Finished with the session, the worker deletes its working copy.

**Changing the outcome.** The `bash` step is the one to remove. With `bash` disabled for this agent, and no custom tools or MCP servers that write to the sandbox's filesystem, local changes are prevented as well.